**A Pro subscriber's default moved from Sonnet to Opus**

Jonas is a hobbyist on the Claude Pro plan who uses Claude Code on weekends to build a home inventory app. He never set a model and remembers always being on Sonnet. After he updated to v2.1.280, `/status` showed Opus 5.5.

That release changed two aliases, the short names that Claude Code resolves to model versions. In v2.1.280, `default` changed to Opus 5.5 on subscription plans and the Anthropic API, whereas earlier versions used Sonnet on Pro and Team Standard. In the same release, `opus` changed to resolve to Opus 5.5 on the Anthropic API, Claude Platform on AWS, Amazon Bedrock, and Google Cloud's Agent Platform.

If Jonas prefers Sonnet, which suits lighter, well-scoped tasks, he can run `/model sonnet`. Running `/model default` returns him to his account's default.